# Which auto mode variables should a self-hosted runner keep?

**Why do these variables matter now?**
Claude Code auto mode's checks are moving to the server, and self-hosted runners (public beta, Team and Enterprise plans) should be updated before February 16, 2027. Two settings turn the checks off:

```
CLAUDE_CODE_AUTO_MODE_SERVER=0
CLAUDE_CODE_DISABLE_EXPERIMENTAL_BETAS=1
```

The normal action is to remove both.

**Our gateway needs the betas variable. What then?**
When a gateway or cloud provider needs `CLAUDE_CODE_DISABLE_EXPERIMENTAL_BETAS=1`, leave it in place and add the override:

```
CLAUDE_CODE_DISABLE_EXPERIMENTAL_BETAS=1
CLAUDE_CODE_AUTO_MODE_SERVER=1
```

**Where does the override go?**
Put `CLAUDE_CODE_AUTO_MODE_SERVER=1` in the runner's environment. If the betas variable is set in managed settings, put the override in managed settings.

**Our sessions call the Anthropic API through `HTTPS_PROXY`. Does the override help?**
No. For sessions that reach the Anthropic API directly or through `HTTPS_PROXY`, `CLAUDE_CODE_AUTO_MODE_SERVER=1` doesn't override `CLAUDE_CODE_DISABLE_EXPERIMENTAL_BETAS`. Remove the betas variable once any proxy in the path accepts beta features.

**We use on-demand runners. Where do we edit the variables?**
On-demand runners are the ones that your `spawn-runner` hook boots for queued sessions. Make the changes in the image and the environment variables that this hook uses.

**How do the edits take effect on those runners?**
Don't restart an on-demand runner. Where a fixed runner would be restarted, start a new session on a newly started runner, and use that session to confirm that server-side checks are on.